The BoardWise MCP server, available as a plugin on the Claude marketplace, is built for licensed professionals who face state licensing-board matters. Its listing names five groups explicitly: nurses, physicians, pharmacists, social workers and CDL holders. That list is not closed, since it ends with "and others." For every one of these professions, BoardWise offers general educational information and not legal advice.